The Enterprise Frontier Safeguards (EFS, beta) application for Claude Platform is at https://portal.anthropic.com/programs/efs-application. Sign in there with your Claude Console account; anyone creating an account should select **Company or organization**. Next, choose the organization that is applying. Clicking **Start application** then brings up prompts that you follow to submit.